**Pix tools in PicPay's Claude plugin: which ones are there?**

The PicPay plugin on the Claude marketplace lists three tools whose names begin with `pix_`:

- `pix_contacts_list`
- `pix_keys_list`
- `pix_limits_get`

Their names point to Pix contacts, Pix keys and Pix limits respectively. Two of the identifiers end in `_list` and one, `pix_limits_get`, ends in `_get`. The three Pix tools are part of the 17 that PicPay's listing names, alongside tools for account balance, statements, bill slips, cards and card invoices, investments, piggy banks and Open Finance.